**Every skills example I've seen uses `claude-opus-5-6`. Is it Opus-only among the Claude 5 models, or could I choose Sonnet?**

Sonnet works, and so do several other families. Skills in Claude Managed Agents, a beta feature, support these Claude 5-generation model IDs:

- Sonnet: `claude-sonnet-5-6`, `claude-sonnet-5-5`, `claude-sonnet-5`
- Opus: `claude-opus-5-6`, `claude-opus-5-5`, `claude-opus-5`
- Haiku: `claude-haiku-5-5`
- Fable: `claude-fable-5-2`, `claude-fable-5-1`, `claude-fable-5`
- Mythos: `claude-mythos-5-2`, `claude-mythos-5-1`, `claude-mythos-5`

In addition, `claude-mythos-preview` is supported. Set whichever ID you choose as the `model` value when creating the agent, next to its `skills` array. Several Claude 4-generation models are supported as well.